**What the agent sees when the server refuses a risky call**

A refused high-risk call does not halt a Claude Managed Agents session. Instead of the tool's output, the agent is handed an error tool result, flagged with `is_error: true` and reading `Permission to use {tool_name} has been denied.`, and the session carries on from there. Nothing was executed for that call. This handling belongs to the `auto` permission policy, in which the server evaluates every tool call and denies the ones it rates high-risk.